Several AI reviewers have approved a study, and the research lead still suspects something was missed. Is another review worth the trouble? A testimonial on Anthropic's Claude Platform page recounts a case where it was. The customer asked Claude Fable 5.1 to review a clinical research project for Rakuten Medical that three other frontier models had already signed off on. By the customer's account, Fable 5.1 "found a gap none of them had seen and insisted on testing it further." It then proposed a completely new hypothesis, which turned a dataset the team had written off into a new research direction in one afternoon. The customer said it was the first time a frontier model like Claude had empowered it to explore new research in this way.